**Two agents, two reasons sessions won't begin**

After moving self-hosted Claude Managed Agents from 0.17.0 to 0.20.0, a wedding-planning service finds that neither its seating agent nor its vendor-booking agent can start a session.

Releases after 0.17.0 added two checks on agent definitions, and each agent fails one.

The seating agent has a custom tool called `ant__assign_table`. Custom tool names can't start with `ant__`, so the tool needs a new name in a new agent version.

The vendor-booking agent is a coordinator that directs subagents. It writes a skill's version as `latest`, while a subagent writes the newest version number. Those count as different values even when the number is the newest, and sessions don't start if a coordinator and its subagents write one skill's version differently. The fix is to use a single value and point the coordinator to the updated subagents.